**Questions and answers: Claude tools for evals and security review**

These answers follow Anthropic's "The path to an AI-native SDLC: where and how to start", dated December 17, 2026. SDLC stands for software development lifecycle.

*What is an eval, and where does a team find one?*
Evals are test cases that define correct results for a team. The advice is to look for them in the team's own repos, as part of Step 1, in which teams agree on overall targets.

*Is there a command that helps assemble an eval set?*
Yes. `/eval-builder` can help build one from a team's own pull requests. It was in beta when the article was published.

*Are saved session transcripts useful?*
For teams that save them, they are. A team can direct Claude to the transcripts and ask how engineers actually used the skill or workflow it wants to evaluate. Claude can extract the tasks it was given, the points where people corrected it, and which models, settings and costs were involved. Those corrections make good test cases.

*Do Claude Code's security tools replace existing scanners?*
No. They run in addition to an organization's current scanners.

*What can a team do if Anthropic's managed products are not an option?*
The same practices still apply. The team can run `/security-review` and the open-source security review GitHub Action on its own.